At 3 a.m. an error alert wakes Jonas, the on-call engineer for a food delivery service. He opens an empty terminal, digs out the stack trace, and scrolls through recent commits, as he does every time.

A cloud scheduled task in Claude Code with an API trigger can do that first pass. His monitoring tool calls the task's API endpoint, an HTTP POST with a bearer token, when an error threshold is crossed, passing the alert body as `text`. The task's prompt tells Claude to investigate the alert in the fire payload, the data sent with that call. Claude pulls the stack trace, correlates it with recent commits in the repository, and opens a draft pull request with a proposed fix and a link back to the alert. Jonas reviews that PR. The feature is in research preview.